"Claude can't see the lift schedule, and I don't know where to look," says a developer at a ski resort. The first test request from Anthropic's side to the resort's internal server failed.

The resort runs an MCP tunnel on Claude Platform, a research preview feature, installed on Kubernetes with the Anthropic Helm chart. The `mcp-tunnel` Deployment has two containers whose logs matter when the end-to-end check fails: `mcp-proxy`, the proxy configured with routes to the upstream MCP servers, and `cloudflared`, which connects out to the tunnel edge. Read both, choosing each one with the `-c` flag:

```bash
kubectl -n mcp-tunnel logs deploy/mcp-tunnel -c mcp-proxy
kubectl -n mcp-tunnel logs deploy/mcp-tunnel -c cloudflared
```

With that output in hand, the developer can consult the MCP tunnels Troubleshooting page, which covers connectivity, TLS, and routing issues.